The founder of a two-person booking startup, Emeka, has two worries this week. A new search screen will query his data in a way the tables were never tuned for, and he must alter a table that customers use all day. His database runs on PlanetScale, and he has no database specialist to ask.

The PlanetScale plugin in the Claude marketplace can be asked for design and migration advice as well as for data. Its listing gives two example prompts that match his worries: "Help me design an index strategy for this query pattern" and "What's the best way to run this schema migration safely on PlanetScale?"

Such questions fit the plugin because it includes expert database skills. According to the listing, these give Claude deep knowledge of areas including indexing strategies and production-safe migration workflows. Emeka installs the plugin and asks both questions in natural language.